Case manager Sofia keeps a hand-typed list of trainees and counts job placements on a calculator before each staff meeting. Her program already has an Excel toolkit built with Claude, including an evaluation framework that lists indicators and targets, but her list isn't tied to it.

As a follow-up, Claude can design a participant tracking sheet connected to that framework. Sofia continues the conversation with this request:

```
Design a participant tracking sheet that connects to the evaluation
framework. Include fields for intake data, training progress,
certification completion, job placement details, and retention
milestones. Add dropdown menus for status tracking and automatic
calculations showing progress toward outcome targets.
```

The fields follow each participant from intake to retention, the dropdowns record status, and the automatic calculations replace her manual count of progress toward the targets.